**What does `read:compliance_org_data` get me on the Connectors API, and where would I see who denied a connector request?**

From December 9, 2026, a Compliance Access Key with the `read:compliance_org_data` scope could read two things through the Admin API's Connectors API: your organization's connectors and its connector requests. The Connectors API was in beta for Claude Enterprise organizations at that date.

For decisions, look in the Compliance API's Activity Feed. It records the approvals, denials, and blocks that Enterprise Admin API keys make, so a denial issued by a script using such a key appears there. Use the Connectors API for the connectors and requests themselves, and the feed for those keys' actions.